Turning on file support adds work for anyone whose self-hosted Claude Managed Agents deployment makes access decisions in an authorization service of their own. Providing a file store switches on the Files API, a preview feature on self-hosted servers, and the custom service also has to carry rules for file operations. Those operations are identified by the `file:` prefix, as in `file:attach` and `file:get`.